A confidence above 0.8 together with a true `isFinance` value is required before two labels are applied in one example from the Claude Agent SDK email-agent demo (anthropics/claude-agent-sdk-demos): "Finance" and the category.

```typescript
if (analysis.isFinance && analysis.confidence > 0.8) {
  await context.addLabel(email.messageId, "Finance");
  await context.addLabel(email.messageId, analysis.category);
}
```

Here `analysis` comes from `await context.callAgent({ prompt, schema })`, whose prompt includes the email's from, subject and body. The object schema defines `isFinance` (boolean), `category` (`"invoice"`, `"payment"` or `"statement"`) and `confidence` (number). This TypeScript code is the Finance Email Labeler's AI option, meant for when `callAgent` is implemented.